**Code review: is this continuation request safe to merge?**

*A teammate's Python handler for paused Agent Skill runs appends the paused response and calls the Messages API again with only the `skills` list in `container`. It looks fine to me. Am I missing something?*

It has a bug. After a `pause_turn` stop reason, a follow-up request with no container ID runs in a new container, so the files Claude made earlier in the turn are lost. The fix is an `id` field in the same `container` object that lists the Skills:

```python
messages.append({"role": "assistant", "content": response.content})
response = client.messages.create(
    model="claude-opus-5-6",
    max_tokens=4096,
    container={
        "id": response.container.id,
        "skills": [{"type": "anthropic", "skill_id": "xlsx", "version": "latest"}],
    },
    messages=messages,
    tools=[{"type": "code_execution_20250825", "name": "code_execution"}],
)
```

Here `response` is the paused response, and the `skills` entry should be whichever Skill the first request used.